**I'm new to embedding Zoom in a Mac app and was sketching the request path. My guess is the app calls the Meeting SDK straight away and only fetches a signature if it's asked for one. Does that match the Zoom plugin's reference flow?**

No. In the macOS Meeting SDK reference flow from the partner-built Zoom plugin for Claude (anthropics/knowledge-work-plugins), two components sit between the app and the SDK, and the signature service comes before the SDK:

```text
macOS App -> Meeting Coordinator -> Backend Signature Service -> Meeting SDK
```

Each stage carries its own concern. User actions enter at the macOS app. State and retry policy belong to the meeting coordinator, which is the join/start state machine. The backend signature service holds the role/token policy. The Meeting SDK reports through service delegates.